**Can't I save time by closing the stream as soon as my one workflow run ends? I only asked the Managed Agents session for a single job.**

Keep reading. In Claude Managed Agents (beta), `workflow_run.status_ended` closes a run, not the work. The agent then takes a turn on the run's ending notice, and it can start another run during that turn. The Python branch for this event has no `break`:

```python
case "workflow_run.status_ended":
    open_runs.discard(event.workflow_run_id)
    print(f"Run {event.workflow_run_id} ended: {event.result.type}")
```

Drop the ID from your set of open runs, log the result type and continue. The loop stops at a `session.status_idle` with `end_turn` and no run open, or at `session.status_terminated`. A run ended by archiving or terminating the session gets no agent turn, and the termination event follows instead.